**Flashcards: who has to do what for Claude Opus 5.6**

These cards cover Messages API code. Claude Managed Agents has its own steps for moving an agent to a new model.

**Front:** Which starting models call for removing beta headers that Claude Opus 5.6 doesn't need?
**Back:** Claude Opus 4.7, 4.6, 4.5 and 4.1. Only the unneeded headers go.

**Front:** You run agentic work on Claude Opus 4.8. Which beta feature is worth trying after the move?
**Back:** Task budgets (beta). The same suggestion covers Claude Opus 4.7, 4.6, 4.5 and 4.1.

**Front:** Claude Opus 4.8 and Claude Opus 4.7 differ on one of the two cards above. Which one?
**Back:** Header removal begins at Claude Opus 4.7, while task budgets begin at Claude Opus 4.8.

**Front:** For which two models should you examine how the code reads tool input?
**Back:** Claude Opus 4.5 and Claude Opus 4.1. Do it before the code runs on Claude Opus 5.6.

**Front:** An agent uses context editing. What do you confirm, and for which starting models?
**Back:** Confirm that the agent saves tool results. The step covers Claude Opus 5.5, 5, 4.8, 4.7, 4.6, 4.5 and 4.1, plus Claude Sonnet 5.5 and Claude Sonnet 5.

**Front:** Can a team on Claude Opus 5.5 or Claude Sonnet 5.6 skip refusal planning?
**Back:** No. Every migration to Claude Opus 5.6 includes planning for refusals and setting up a fallback. Teams on Claude Sonnet 5.5 or 5.6 also replace any Sonnet model that they name as an advisor or a fallback.